A study coordinator at a trial site notices that one participant has skipped two visits, and another has skipped three but still answers the phone. She wants to know which of them, if either, counts as having dropped out of sight.

The answer comes from Section 7.3, Lost to Follow-Up, of `FDA-Clinical-Protocol-Template.md`, an asset of the clinical-trial-protocol skill in the anthropics/healthcare GitHub repository. The template is a suggested format for Phase 2 and 3 trials funded by the National Institutes of Health and run under an FDA Investigational New Drug (IND) or Investigational Device Exemption (IDE) application. It considers participants lost to follow-up "when they stop reporting to scheduled study visits and cannot be reached to complete all protocol-required study procedures." Both conditions matter. The participant who still answers the phone has missed visits but has been reached, so he does not meet that definition.